**Aren't `user` and `assistant` the only roles?**

*Last I checked, Claude's `messages` array had two roles, so a new rule mid-session meant rewriting `system`. Still true?*

That has changed on select models. The Messages API accepts mid-conversation system messages: append an entry with `role` `"system"` to `messages` at the point where the instruction starts to apply.

```json
[
  {"role": "user", "content": "Draft the release summary."},
  {"role": "assistant", "content": "Here is a draft."},
  {"role": "user", "content": "Add the fixes."},
  {"role": "system", "content": "From now on, use British spelling."}
]
```

Rewriting the top-level `system` field invalidates the prompt cache for everything after it, while appending keeps the cached prefix usable when caching is enabled. Placement rules apply; here the message follows a `user` turn and ends the array.